A few hours can pass before recent usage is added to an organization's spend total on Claude Models on Google Cloud (Anthropic managed). Picture a heavy job that crosses a spending threshold: its calls can continue to go through for a while, and that extra usage is billed. Discounts don't reduce the tally either, because it uses list prices. This delay affects both kinds of threshold, the usage tier's monthly spend cap and any spend limit that the organization sets.